**What happens if the same webhook event gets delivered twice to the Vercel sandbox function?**

The Vercel self-hosted sandbox quickstart (anthropics/claude-quickstarts) deduplicates deliveries on the event ID. It keeps that record in the function instance's memory and tracks "handled" events and "in flight" events separately. This protection is best effort only, since Vercel may serve a retry from another instance that has no memory of the first delivery. Nothing depends on it, though. Claiming a work item from the self-hosted environment's queue is atomic on the server, so correctness does not rest on the in-memory check.